Someone who wants to create Google Ads, manage them and report on them while working in Claude can find a plugin for that job in the Claude marketplace. It appears in both the Marketing category and the APIs category. The developer is Markifact, and the plugin is called Google Ads by Markifact.